Retiring a legacy workspace key does not always mean issuing a fresh Developer API key for the Claude API. Of the three replacement paths, two use a different method. When the workload has an identity provider, it can do without any long-lived key, and the method is Workload Identity Federation. When the code is something you run on your own machine, the method is CLI sign-in. Only code outside those two situations gets a new personal or service account key.